**Peer learning and mentorship in Anthropic's life sciences AI guide**

Anthropic's Enterprise AI Transformation Guide for Life Sciences suggests that organizations consider peer learning and mentorship as they scale AI adoption. The arrangement pairs experienced users with colleagues who are just starting out. The guide lists three ways for the pairs to work together: regular check-ins, shadowing in real workflows, and problem-solving sessions.